The use-case-triage skill, part of the ai-governance-legal plugin in Anthropic's claude-for-legal repository, classifies proposed AI use cases as approved, conditional or not approved. Its Step 2 is called registry lookup. In that step the skill directs Claude to open the use case registry stored in `~/.claude/plugins/config/claude-for-legal/ai-governance-legal/CLAUDE.md`, the team's practice profile, and search it for a direct or close match to the proposal. Where the registry holds a directly matching entry, Claude is told to apply that entry.